Priyanka leads a team that includes developers, a help desk and one analyst. All three groups use Claude, and each has told her some version of the same thing: it starts over every time. Before she tries a memory plugin, she wants to know which of these jobs it is meant for.

The Mem0 listing on the Claude marketplace names uses that match each group. It describes Mem0 as useful for coding assistants that remember your codebase conventions, for support agents that recall customer history, and for research workflows that build context over weeks. It then adds a general case, "any use case where Claude resets back to zero today." These are the listing's own claims about fit. The common reason behind them is that Mem0 gives an agent memory that persists across sessions.